Three services at a verified cloud-security company were written in three different quarters: a config scanner on `claude-mythos-5`, an alert summarizer on `claude-mythos-5-1`, and a new attack-path mapper on `claude-mythos-5-2`. An old README also mentions `claude-mythos-preview`. A new hire asks how these relate, and why the summarizer runs short of headroom whenever the scanner does its nightly sweep.

The names are one lineage. The invitation-only `claude-mythos-preview` came first and was succeeded by Claude Mythos 5, which Claude Mythos 5.1 succeeded in turn. Claude Mythos 5.2 is the current release.

The nightly squeeze has a simple cause: Claude Mythos 5.2, Claude Mythos 5.1 and Claude Mythos 5 share one combined rate limit. The scanner's traffic draws on the same allowance as the other two services, so the team should budget all three together.